**Q: My inline shell line fails, and so does my `@` file include. I suspect both could be `allowed-tools` issues. Reasonable?**

Reasonable: tool permissions appear in both checklists that the plugin-dev command-development skill gives for Claude Code slash commands, alongside other causes.

For failing bash execution (a line such as ``!`git diff --name-only` ``), check that `allowed-tools` includes Bash, verify the command syntax inside the backticks, test the command in a terminal first, and check for required permissions.

For failing file references (the `@` syntax that includes a file's contents, as in `@package.json`), verify that the `@` syntax is correct and the file path is valid, ensure the Read tool is allowed, and use absolute or project-relative paths.